**Q: What exactly is a "spend limit" object in the Claude platform's organization API?**

A `SpendLimit` object represents one configured spend limit: a cap on metered spend that applies to one scope for one period. The scope says what the cap applies to, and the period is the window over which it resets. Two fields identify the object. The `type` field, the object type, is always `spend_limit`. The `id` field holds the limit's unique tagged ID, which has the form `spl_...`. A fragment showing just those two fields looks like this:

```json
{
  "type": "spend_limit",
  "id": "spl_..."
}
```

Because each object pairs a single scope with a single period, one `SpendLimit` describes exactly one cap.